A marketing specialist at a hospital foundation invites the Slack assistant to her events-planning channel. The invitation goes through, but when she mentions it with a question she gets a notice that it is disabled there, and she files a help desk ticket thinking something broke.

Nothing is broken. Her organization has limited Claude Tag, the Claude app that works in Slack channels, to channels approved as free of protected health information, a setup that needs the Enterprise plan. Any workspace member can still invite `@Claude` to a channel that isn't approved. Claude stays silent there, and an @-mention gets a notice that Claude is disabled in that channel instead of a reply.

To get answers, she needs the channel approved. An Owner or a Claude Tag admin can then turn on its **Enable Claude Tag in this channel** switch.